**Beyond cutting, what finishing touches does Cardboard handle? Captions, audio, color?**

All three, according to Cardboard's listing in the Claude marketplace. For text, the AI video editor can add word-by-word captions and animated titles. For audio, it can add music, sound effects and a voiceover. On the picture side, the listing says Cardboard can reframe a shot to keep the speaker in view, remove the background, or change the look with a color grade, which is an adjustment of the footage's colors.